Candidates rehearsing on a mock-interview app notice an awkward pause while the feedback on each answer is written out. The app runs on Claude Opus 5, and its developer wonders what quicker writing would cost and whether a newer Opus model changes the figure.

Fast mode on Claude Platform delivers up to 2.5x higher output tokens per second at premium pricing. The rates per million tokens (MTok) are:

| Model | Input | Output |
| --- | --- | --- |
| Claude Opus 5.6 | $8 | $40 |
| Claude Opus 5.5 | $8 | $40 |
| Claude Opus 5 | $10 | $50 |

Staying on Claude Opus 5 means paying $2 more per million input tokens and $10 more per million output tokens than on Opus 5.6 or 5.5. Fast mode is also in research preview for Claude Opus 5. It can't be used with the Batch API.